An agent pause on a self-hosted Claude Managed Agents server interrupts the agent's running sessions and refuses new work until the agent is unpaused. It gives no protection to the `/workspace` volumes of sessions that are terminated, archived, or deleted. Those three kinds of session can lose the volume, and the files on it, at any time, even while the agent stays paused.